An on-call setup in Claude Tag puts two limits on the Claude Tag API (beta, Claude Enterprise organizations only). First, the API can neither attach nor detach the setup's own Bundle, a Bundle being a named set of access for Claude in Slack. Second, where the on-call setup manages a channel or workspace, the API can't change the attachments in that place.